An observability engineer named Tomasz notices that prompts from developers' terminals have begun to arrive in the collector he built for desktop app usage. Meanwhile, an older collector that the laptops' own managed settings point to has stopped receiving them.

Both effects come from the **OTLP endpoint** field on the **Telemetry & updates** page of the Enterprise Admin Console. When that field is filled in, Claude Code terminals that are signed in to the organization and follow the console also send OpenTelemetry data to that collector. The data includes whatever is selected under **Content capture**, such as prompts and responses. A different collector named in the computer's managed settings stops getting that data.

Claude Code doesn't ask developers before it sends this telemetry. An admin who keeps the field filled in should therefore tell developers what is collected, and should review the field before turning on sign-in from Claude Code.